**Q: One of our Managed Agents agents on Amazon Bedrock hands work to other agents. Where can I see in Terraform which ones it is able to start?**

Look under `multiagent` in the `anthropic_beta_bedrock_agent` data source of the Anthropic Terraform provider. That attribute holds the agent's multiagent orchestration configuration, and it has a single read-only nested attribute, `coordinator`. Inside it, `multiagent.coordinator.agents` is a list of the agents that the coordinator may spawn as session threads. Each agent in the list is resolved to a specific version, so you see which version of each agent the coordinator may spawn. When the agent is single-threaded, `multiagent` is null. The provider is in public beta, and breaking changes may require updates to your configuration.